**Pause agent** in the console of a self-hosted Claude Managed Agents server does the job of the HTTP pause request. Two conditions govern its use: the console must show risk detection, and the agent must be neither archived nor already paused. Go to **Agents**, open the agent, and compare the ID in the URL with the one you mean to stop. Click **Pause agent**, then confirm. Pausing ends the sandboxes of the agent's sessions, idle ones included, and unpausing doesn't bring back their processes or logs.